Every evening, a newsroom's archive assistant condenses the day's long research chats with one scheduled request. Chats that included a slow archive retrieval fail with a 400 error, although each retrieval finished hours earlier.

The scheduled request sets the `compaction` parameter, which is compaction on demand, and that isn't available with async tools on the Claude Messages API. The retrieval tool answers first with a running result (`status: "running"`) and later with a late result. While either kind is in `messages`, a request that sets `compaction` returns a 400 error, even after every call has ended.

For these chats, switch to compaction at a token threshold with the `compact_20260112` edit. It is supported because it isn't the `compaction` parameter. Keep the messages before a `compaction` block if a call was still running there or the block has no summary.